Undo clear and Redo clear are actions that Claude Desktop added to Code sessions in v19.9903.0 (2026-12-10). Their purpose is to bring back messages from before a `/clear` command was run in the session. They also work after a restart, so earlier messages can still be brought back at that point.